Values that a Claude Code self-hosted runner passes to its wrapper script or `command` hook may hold JSON, sentences, or permission rules, all with characters a shell can act on. Quoting is the normal protection, but it doesn't make it acceptable to paste such a value into a string that will be run as a command. The string should name the variable and not contain its value:

```bash
eval 'echo "${CCR_SESSION_ACCOUNT_EMAIL:-}"'
```

This applies to strings executed by `eval` and by `sh -c`. Team and Enterprise plans have self-hosted environments in public beta.